**Postmortem: a conversation ID arrived and the prompts vanished**

*Background.* A support bot built on the Anthropic Python SDK exported OpenTelemetry spans. Spans omit prompts and responses unless asked, since the content mode defaults to `metadata_only`, so the team had switched capture on in code:

```python
client = Anthropic(open_telemetry={"traces": {"content_mode": "content"}})
```

*What changed.* To group the calls of one chat, a developer added a conversation ID, which the SDK writes to the span as `gen_ai.conversation.id`:

```python
chat = client.with_options(open_telemetry={"conversation_id": "conv_42"})
```

Spans from `chat` carried the ID but no prompts or responses.

*Cause.* `with_options()` returns a copy of the client, and the `open_telemetry` value given to it replaces the old value entirely. The new dict had no `traces` key, so the content mode returned to its default.

*A fix that failed.* The on-call engineer set `ANTHROPIC_OPEN_TELEMETRY_TRACES_CONTENT_MODE=content`. That variable does enable capture for a client configured purely from the environment. Here it did nothing, because the SDK never blends code settings with environment settings. Once `open_telemetry` is passed, each nested key left out takes its default even if its variable is set. The same rule makes `Anthropic(open_telemetry={"tracer_provider": provider})` run in `metadata_only` mode whatever that variable says.

*The fix that worked.* Start from the client's current value and add the new key:

```python
chat = client.with_options(
    open_telemetry={**client.open_telemetry, "conversation_id": "conv_42"}
)
```

*Follow-up.* The team confirmed that its IDs are opaque strings like `conv_42`. A conversation ID is exported in `metadata_only` mode as well as in `content` mode, so it must never hold personal data or secrets.